**Deciding what to do next once a stream finishes**

An application that streams from the Claude Messages API still has to choose between using the reply, running a tool or continuing truncated output, and that choice depends on why generation stopped. The first event cannot help, because `message_start` reports the reason as `null`. The remaining event types, with a single exception, do not include the field at all. That exception is `message_delta`, and Python code using the Anthropic SDK gets the value there through `event.delta.stop_reason`.